**One package for both sides of an MCP App**

Adding interactive UI to an MCP server for Claude involves two jobs. On the server, tools and resources need UI metadata attached to them. In the browser, the rendered UI needs a small client through which it communicates with the host, the application that displays it. Developers don't need a separate library for each job: the server helpers and the browser client both ship in the npm package `@modelcontextprotocol/ext-apps`, known as the MCP Apps SDK and developed on GitHub at `modelcontextprotocol/ext-apps`.